When an email arrives with a PDF or DOCX file attached, an agent can retrieve the file by its ID and get the text extracted from it; text extraction is listed for those two formats. The tool used for fetching attachments is `get_attachment`, and it is part of the AgentMail connector, which gives AI agents their own email inboxes in Claude.